**Customer-owned storage: testing a bucket, then choosing workspaces**

Customer-owned storage, part of Enterprise Frontier Safeguards (EFS, in beta) on Claude Platform, keeps a workspace's Sealed Safety Data in a bucket in your own cloud account. A Google Cloud Storage bucket goes through two stages before a workspace uses it. First, the bucket passes **Test setup** in the Claude Console, or it is activated through the Admin API. Second, it is selected (Console) or attached (Admin API) for each workspace that should use it. The second stage is repeated workspace by workspace.